`updates` is the required array on a `claude_user_settings_updated` activity in Anthropic's Compliance API feed (`GET /v1/compliance/activities`), and it lists changes to a user's personal settings. An entry has a `type` naming the setting, plus optional, nullable `previous_value` and `current_value` fields. Those values are strings for `full_name` and `display_name`, and booleans for toggles such as `artifacts_enabled`, `latex_enabled`, `analysis_tool_enabled` and `chat_suggestions_enabled`. A fragment with one toggle:

```json
{
  "type": "claude_user_settings_updated",
  "updates": [
    {
      "type": "artifacts_enabled",
      "previous_value": false,
      "current_value": true
    }
  ]
}
```